At his desk, a developer building an eval for a library's Claude-powered book recommender gets several setup choices at once as clickable options. In a headless run, with no interactive interface, the choices arrive one by one as short questions, and he suspects a fault.

Both behaviors are expected in the claude-api skill's `/claude-api build-eval` workflow. Decisions normally go through the `AskUserQuestion` tool, which can batch up to four related questions in one call, each with two to four options. The recommended option is listed first and labelled "(Recommended)". The tool automatically appends a free-text "Other" option, so none is added by hand, and he can type an answer that the list lacks, such as taking inputs from past librarian requests.

`AskUserQuestion` may be unavailable in headless runs. The workflow then falls back to asking one short question at a time.